**Q: Is there a sample somewhere of what Anthropic's small business contract reviewer actually produces?**

Yes. Anthropic's Small Business plugin, kept in the GitHub repository anthropics/knowledge-work-plugins, has a contract-review skill with a reference example file named `flagged-summary-saas.md`, at `small-business/skills/contract-review/reference/examples/`. The file is a worked sample of the skill's output. Its scenario is made up: a 12-person consulting firm asks, "Review this SaaS agreement before I sign," and supplies an 18-page SaaS Subscription Agreement on a mid-size software vendor's template, governed by California law. SaaS means software as a service, here project management software sold by subscription. The review is written for the consulting firm, the customer about to sign.